**Every survey, a handful of people write furious paragraphs about one issue and it hijacks the whole summary. How do I stop that when Claude does the theming?**

Tell Claude how to weight the responses. The recommended engagement survey prompt for Claude Cowork includes this instruction:

```
separate loud-minority comments from broad signal
```

That phrase tells Claude to weight a theme by the number of distinct respondents who raised it, not by how forcefully a few people wrote about it. Under that rule, a topic mentioned briefly by many different employees counts as broad signal, while one pressed hard by just a few counts as a loud minority.